**Which account to use when returning to the old Claude Science app**

For anyone who had already worked in the standalone app, the right credentials on a return visit were those of the same Claude account used earlier. A Claude account was how people signed in to the Claude Science desktop app once it opened on their computer. This describes a closed product. Claude Science has moved into Claude, and the desktop app's access period finished on December 16, 2026, or on January 8, 2027 for Enterprise.